An automated app opens pull requests in Mei's repository, and the security job fails each time it does. She is tempted to let every bot through.

In the Claude Security plugin's GitHub Action, `allowed_bots` lists, comma-separated, the apps and bots whose events may start a scan. It names none by default, and the job fails for any other app. Anyone whose text can make such an app push can steer a scan, so Mei names only apps she trusts and never `*`.

Two related inputs default to `false`. `scan_drafts: true` has draft pull requests scanned; if GitHub does not say that the author has write access, a draft goes on to the scan anyway, and the job fails if whoever caused the event has none. `dangerously_scan_external_branches: true` lets the job go on for an external branch.